Noor delegates test writing to a dedicated helper agent in Claude Code. She wants a script to run at the moment the helper wraps up, and she wants the helper's other automatic checks to leave the main conversation alone.

Hooks placed in the subagent's YAML frontmatter behave this way. Claude Code runs a subagent's hooks only while that subagent is running and removes them once it finishes, so they don't linger afterwards.

For the wrap-up script, Noor can write a `Stop` hook in the frontmatter. Claude Code converts it to `SubagentStop`, the event fired when a subagent completes. If the agent file is a project subagent, its frontmatter hooks run only after she accepts the workspace trust dialog for the folder the file came from.